The `/claim-chart` skill, part of the Litigation Counsel plugin in Anthropic's claude-for-legal repository, builds civil element charts that map each element of a cause of action or defense to pin-cited evidence. Step 5 of its civil workflow, titled "Phase-aware framing," tells Claude to ask which phase the case is in. The four phases are pre-filing or pleadings, discovery, motion for summary judgment (MSJ), and trial. The chart itself stays the same whatever the answer, and only the framing of the output changes.